To find out who has been synced from an Identity Provider and will receive an account in Claude or Claude Console, an administrator of an organization that uses SCIM directory sync looks at the Directory. Anyone listed there will be provisioned. This check applies to Enterprise and Console organizations, the only ones where SCIM is available. The Directory is reached by clicking "Manage SCIM" in the User provisioning section.